**Understanding the Claude Desktop notice about older servers**

Claude Desktop can show a notice that reads "Claude may stop connecting to some older servers." It warns in advance about a security change and does not report a failure. Nothing is broken when it appears, and an organization sees it even if none of its servers is affected. The notice has a **Details** window, which carries one of two titles: **Some servers may need an update** or **An upcoming change for some servers**.

The change concerns the commands that Claude runs inside chats and tasks, such as `curl`, `git`, and `ssh`. When Claude runs them there, they will stop connecting to HTTPS and SSH servers that support only older encryption methods. Finite field Diffie-Hellman key exchange and DSA keys are two examples of those older methods.

The preparation steps are meant for two deployments: Claude for Government and Claude Desktop on third-party (3P). A 3P deployment with the Enterprise Admin Console is subject to the same change, although its users never see the notice.

Servers need to be ready by January 4, 2027. If the notice itself or the changelog gives some other date, January 4, 2027 replaces it. Hosts for SSH remote sessions are a different matter: they have a notice of their own, with different requirements and dates, and the changelog is the place to look for it.

A user who has read the notice can close it. If the **Details** window is open, click **Done**, and then click the **X** on the notice at the top of the app. Dismissal is not necessarily permanent, since the notice can come back, for instance after the app updates.